The `dcf-model` skill in Anthropic's financial-services repository requires three sensitivity tables, stacked vertically on the DCF (discounted cash flow) sheet starting at row 87. They do not go on a separate sheet. WACC (weighted average cost of capital) vs Terminal Growth occupies rows 87-100. Revenue Growth vs EBIT Margin occupies rows 102-115, with EBIT meaning earnings before interest and taxes. Beta vs Risk-Free Rate occupies rows 117-130. Each table is a 5x5 grid of 25 formula cells, so the three together need 75 formulas, and the skill states that this total is required, not optional.